Code Review in Claude Code skips a `REVIEW.md` (review instructions file) that is in or below a subdirectory with one of these names:

* **Tests**: `test`, `tests`, `__tests__`, `testdata`, `fixtures`, `__fixtures__`, `golden`, `corpus`, `snapshots`, `__snapshots__`
* **Examples**: `example`, `examples`, `sample`, `samples`, `demo`, `demos`
* **Generated code**: `generated`

Each name matches a whole subdirectory name at any depth, ignoring case. A further group of third-party code names is skipped in the same way.